# Reading Claude Code usage analytics as adoption signals

Claude Code usage analytics let an organization on a Team or Enterprise plan, or in the Claude Console, see how its people use Claude Code. The **Usage** tab refreshes daily, and three of its views speak directly to adoption.

The first is the suggestion accept rate, also called the code acceptance rate. It is the percentage of Claude Code suggestions that the team accepts, and reviewing it tells an organization whether its teams find those suggestions valuable. When the figure comes in below what the organization expected, one response to consider is more training on effective prompting techniques.

Activity trends form the second view. They give a day-by-day picture of active users and sessions over time. From that picture an organization can learn when its team uses Claude Code most effectively, and it can check that seat allocation is adequate for peak periods.

The third view moves from the organization to the person. Individual usage lists each team member's email address alongside the total lines of code that member has accepted in the current month. Watching these patterns reveals power users, and those people can pass their best practices on to the broader team.

Timing affects how the numbers should be read. Usage metrics cover the current calendar month and reset when a new month begins, while the historical charts show daily granularity for following trends over time.